A user attaches a PowerPoint deck in Chat on Claude Desktop connected to Claude for Government, and Claude can't open it. The same trouble can hit Word and Excel attachments, as well as very large PDFs. Three explanations are likely. The installed app may be old, the device may be one on which Claude Desktop is unable to start Claude's workspace, or the user may not have the **Advanced file analysis in Chat** setting in effect.